A language-learning app uses one Claude model to grade flashcards and another to plan lessons. Both call a `record_score` function that needs an integer. The developer has kept a type-fixing wrapper because she assumed that only some models could enforce argument types, perhaps through a special endpoint.

Strict tool use is available on every Claude model through the Messages API, and the applicable endpoint is `/v1/messages`. Setting `strict: true` on a tool definition makes the inputs follow its JSON Schema, with type-safe parameters guaranteed when the stop reason is `tool_use`.

One definition can serve both models in the Python SDK:

```python
client = anthropic.Anthropic()
tool = {
    "name": "record_score",
    "strict": True,
    "input_schema": {
        "type": "object",
        "properties": {"score": {"type": "integer"}},
        "required": ["score"],
        "additionalProperties": False,
    },
}
for model in ["claude-haiku-5-5", "claude-opus-5-6"]:
    response = client.messages.create(
        model=model,
        max_tokens=1024,
        messages=[{"role": "user", "content": "Record a score of 8"}],
        tools=[tool],
    )
```